**Q: Command to get the fingerprint of my CA cert for a Claude Enterprise MCP tunnel?**

With OpenSSL 3, change to the directory that holds `ca.crt`, your certificate authority's certificate, and run:

```bash
openssl x509 -in ca.crt -noout -fingerprint -sha256 | cut -d= -f2 | tr -d : | tr A-F a-f
```

This prints the certificate's SHA-256 fingerprint. The pipeline keeps the value after the equals sign, strips the colons and converts the hex letters to lowercase. Compare the result with the fingerprint that an Owner sees on the MCP tunnel's page in claude.ai. You use it at two points: right after the CA is added to the tunnel, and when confirming that the CA is active before you deploy a server certificate.